**My skill's description is "Provides hook guidance." Short and accurate. Anything wrong with it?**

That exact line is one of the bad examples in plugin-dev's skill-development skill for Claude Code plugins, because it has no trigger phrases, the wording users would say to activate the skill. All three bad examples:

```yaml
description: Use this skill when working with hooks.  # Wrong person, vague
description: Load when user needs hook help.  # Not third person
description: Provides hook guidance.  # No trigger phrases
```

The good example is in third person and lists specific requests and hook events:

```yaml
description: This skill should be used when the user asks to "create a hook", "add a PreToolUse hook", "validate tool use", "implement prompt-based hooks", or mentions hook events (PreToolUse, PostToolUse, Stop).
```